**Q: I've run hiring pipelines for years, and faster screening means little to me if the matches are poor. Did Braintrust report anything on match quality after adopting Claude?**

It did. According to Anthropic's case study of Braintrust, the AI-powered recruiting platform, close to 90% of hires came from matches rated as good or great. The figure describes the share of hires that originated from those highly rated matches between candidates and roles. It appears in the list of results Braintrust achieved with Claude, next to a 25% increase in job applicants for clients using Claude-powered job descriptions and over $150K saved through AI-powered talent screens.